**`tool_choice` of type `tool` got rejected on my warm-up. Will `any` get through?**

It won't. When a Claude API request has `max_tokens: 0`, the form used to pre-warm the prompt cache, both ways of forcing tool use fail with `invalid_request_error`: `{"type":"tool"}` and `{"type":"any"}`. Remove the forced `tool_choice` from the pre-warm instead of swapping one value for the other.

Your tool definitions can stay. Tools render first, ahead of the system prompt and the messages, so a `cache_control` breakpoint on the last system block caches tools and system together. Keep that breakpoint on the last block you share with the real request, not on the placeholder user message. Then read `cache_read_input_tokens` on the first real request to see whether the warmed entry was used.